**Writing tests for session creation: how many async tools failure cases?**

*I want a test case for each async tools error that creating a Managed Agents session can return. What's the list, and do they all look alike?*

Plan for three cases in Claude Managed Agents (beta, header `managed-agents-2026-04-01`). Every one of them has status 400:

1. A model doesn't support async tools.
2. Async tools aren't available for the session.
3. The request sets `async_tools` to `null`.

Cases 1 and 2 have the error code `async_tools_unsupported`, and that code covers only those two of the three. Their messages include `does not support async tools` and `is not available for this session`, respectively. For case 3, the trigger is this field value, which the API doesn't accept:

```json
"async_tools": null
```